**Will adopting message threads shrink my Claude API bill? Sending less data sounds cheaper.**

No. Message threads, a beta feature, stop the resending of the conversation while a thread lasts, and the benefit is a lower time to first token. Cost doesn't fall, because the model still reads the whole conversation on each turn even though you no longer resend it.

The cost saving comes from prompt caching, which bills the repeated prefix at the cache-read rate instead of the input price. For that reason, keep `cache_control` on every request when you use threads. One more check before adopting them: threads don't support compaction on demand or most context editing.